**Q: My understanding is that everything under "Gaps" in an oncall-kit STACK.md has to be fixed before setup can finish. Correct?**

That isn't what the repository's example shows. In the fictional run1-webshop `STACK.md` of anthropics/oncall-kit, a gap can be explicitly accepted for now at the Interview, which is Phase 2 of the setup run. The case given is a missing synthetic-checkout probe. With none connected, the sitrep (situation report) reports real-traffic signals only, so degradation during quiet hours may be detected late. The entry states that risk and then records the decision with its date: "Accepted for now (Interview, 2026-06-02)." The example's other gap, a 403 when the pager key lists services, has a stated fix instead of an acceptance.